# Lecture notes: two questions to settle before connecting a service to Claude Tag

A Claude Tag Bundle gives Claude a way to work with outside services from Slack. Connecting a service takes two decisions, made in order.

## First question: which mechanism?

The answer depends on how the service checks who is calling.

- **It takes an API key, a password or a private key.** Store a credential in the Bundle.
- **It uses something else, such as an OAuth sign-in or a client secret.** Add a connector to the Bundle in claude.ai.
- **It asks for no credential.** Allow its host.
- **It's GitHub.** Add repositories to the Bundle.

Only the first branch leads to the second question.

## Second question: which credential type?

Look at the secret you were issued.

- Private key for the OAuth 2.0 JSON Web Token (JWT) bearer flow: `oauth2_jwt_bearer`
- Key file of a Google Cloud service account: `gcp_service_account_key`
- Username and password: `basic`
- API key or token that goes in an HTTP header: `bearer`

The word "OAuth" appears on both levels, which invites a mistake. A private key for the JWT bearer flow is a Bundle credential, while an OAuth sign-in or client secret needs a connector.

## After both decisions

Bundle credentials can be automated. The Claude Tag API adds, reads, updates and deletes them, so a pipeline or a secrets manager can create a credential and rotate its secret later. The API is a beta (beta header `experimental-claude-tag-2026-10-21`) and only Claude Enterprise organizations have it.

One warning applies to all four types. Whoever can work with Claude in a place where the Bundle is attached can have Claude use the credential. When you request the key, password or key file from the service, ask for no more access than Claude needs.